**How do I tell which token count goes with which cost row in Claude's analytics API? Do I need my own mapping table?**

No mapping table is needed. In the Usage and Cost Analytics API, add `group_by[]=token_type` to your `GET /v1/organizations/analytics/cost` request. Each `token_type` value is the name of the matching field in the response from `GET /v1/organizations/analytics/usage`. For every cost row, read its `token_type`, find the usage field of that name, and divide the row's `amount` (cents) by that count to get the effective rate for that kind of token. This grouping goes on the cost read. Both reads should cover the same date range and share the `model` and `service_tier` groupings, so that you look up the field in the right usage row.